Hannah tried to stop Claude from loading another team's instruction files by listing `packages/web/**` in her settings, written the way she would type it from the repository root. She isn't sure the pattern is in the right form.

The setting she is editing is Claude Code's `claudeMdExcludes`, which skips `CLAUDE.md` files so they never load. Its patterns use glob syntax and are matched against absolute file paths. A relative-style pattern should therefore begin with `**/`, which lets it match anywhere in the tree. The corrected version is:

```json
{
  "claudeMdExcludes": [
    "**/packages/web/**"
  ]
}
```

With this pattern, Claude Code skips every `CLAUDE.md` and every rules file under that package. The root `CLAUDE.md` and the files of the packages Hannah does work in continue to load normally.